**We configured a request hook on our Claude Code self-hosted Agent Proxy. Is the 30-second termination grace period in the pod spec still fine?**

That depends on the hook's timeout. Add 15 seconds to the timeout, and if the total is more than 30 seconds, raise `terminationGracePeriodSeconds` in the Kubernetes Deployment to that total. If the total is 30 seconds or less, the example Deployment's value of 30 can stay.

For instance, a hook timeout of 10 seconds gives 25, so nothing changes. A hook timeout of 25 seconds gives 40, so the pod spec becomes:

```yaml
terminationGracePeriodSeconds: 40
```

After you apply the change, wait for the rollout to finish before you check the proxy, because old pods can still serve requests with their old settings and request hook.